When a user at a law firm asks Claude what is happening on a matter in Referent, the answer can span the matter's status, its chronology, upcoming deadlines, recent documents and correspondence, open tasks, and financial position. Bringing the user up to speed across those areas is the purpose of `matter-brief`, a skill included in the Referent plugin on the Claude marketplace.